**Ask the platform column: should my newsroom helper carry every tool all the time?**

*My newsroom assistant on the Claude API uses prompt caching. It edits drafts with the text editor tool and runs scripts with the bash tool. I enable web search only when a reporter asks for fresh facts, and I add web fetch only when a message contains a link. I also have forty custom tools that are rarely needed. What is hurting my cache?*

The web tools are the cause. The prompt cache is a prefix ordered `tools`, `system`, `messages`. Each time your app flips web search from off to on or back, the system and messages caches are invalidated. Web fetch does the same: adding it where earlier requests lacked it, or dropping it where they had it, invalidates the cached system and messages levels. Decide on both tools at the start of a conversation and keep that setting steady.

A mid-conversation change carries a second risk. On models with preserved thinking, adding the web search tool also invalidates the thinking blocks after the edit, and a request that sends those blocks back can get a 400 error. Changing tools by appending a message avoids that error.

Bash and the text editor are not the problem. Both are standard client tools and bring no caching considerations of their own.

For the forty custom tools, use the tool search tool, which loads tools on demand without breaking the cache. Defer them with `defer_loading`, which keeps them out of the system-prompt prefix. A discovered tool arrives as a `tool_reference` block in the conversation history, and the prefix stays untouched.